An engineering manager, Samir, sees token consumption climb after his developers begin launching groups of Claude Code helpers for nearly everything, typo fixes and dependency bumps included. He wants a rule for when the group approach is worth it.

The groups are Claude Code agent teams, an experimental feature enabled with `CLAUDE_CODE_EXPERIMENTAL_AGENT_TEAMS=1`, where a lead session coordinates teammate sessions. They consume significantly more tokens than one session does. Every teammate keeps a context window of its own, so usage grows with the number of teammates that are active.

Samir's rule can follow the type of work. Research, review, and building new features usually repay the extra tokens. Routine tasks cost less in a single session. He tells his developers to fix typos and bump versions in one session, and to reserve teams for jobs such as a multi-angle PR review or a new module.